At an online retailer, the head of digital wants AI agents taking part in the shopping experience itself and would like outside help that has already worked with banks and merchants. 10Clouds Financial Institutions is one candidate. It is listed in the Select tier among the service partners on the Claude Marketplace, the experts organizations can hire to roll out Claude. By its own description, it is an enterprise AI company that helps financial institutions and e-commerce organizations put Claude-powered solutions into production. The firm says it does this with its proprietary AIConsole platform and a team of 100+ AI, banking and technology experts, enabling enterprises to launch AI agents, AI workflows and agentic commerce solutions at scale.